Kenji builds a tutoring agent for a language school. He wants to adjust two of its memory tools separately and needs the exact spellings that Terraform will accept.

The Anthropic Terraform provider defines them in the `anthropic_beta_bedrock_agent` resource, a Managed Agents agent on Amazon Bedrock. Each entry in `tools.memory_toolset_20261030.configs`, the list of per-tool overrides for the memory toolset, requires `name`, the memory tool that the entry configures. Seven values are available: "memory_list", "memory_read", "memory_search", "memory_write", "memory_str_replace", "memory_append" and "memory_delete".

At most one entry is allowed per tool. If Kenji wants to set both `enabled` and `permission_policy` for the same tool, the two attributes go together in a single entry.

```terraform
tools = [{
  memory_toolset_20261030 = {
    configs = [
      { name = "memory_append", enabled = true, permission_policy = { always_ask = {} } },
      { name = "memory_delete", enabled = false }
    ]
  }
}]
```